**Query rules in a request hook**

A query rule in a request hook, the `request` executable of Claude Code's self-hosted Agent Proxy, has to allow for queries that servers read differently. Before parsing, the rule should block any query that contains a raw `#` or `;`, a byte above `0x7F`, or a broken percent escape. If the rule checks a particular parameter, it should also block a query in which that parameter is repeated.